**The `content` list of a Bash result in code execution**

`content`, inside a `bash_code_execution_result`, lists the files that a Bash command produced for the caller of the Claude API code execution tool. It has one entry for each file the command left at the top level of `$OUTPUT_DIR`, a new, empty directory given to every `bash_code_execution` call. Each entry carries a `file_id`, which retrieves the file through the Files API. Files written elsewhere stay in the container and get no entry. Claude itself doesn't receive this list.